For a $0.50 bill, a ±20% fiat window runs from 0.4 to 0.6, and the TRES `transaction` query expects it as the single string `"0.4,0.6"`, low and high separated by a comma. The window is centered on the document's `origAmount` and passed as `children_FiatValue_Between`. When fiat pricing is unreliable, for instance with pre-priced historical assets, and only then, the `tres-invoice-bill-matching` skill in the TRES Finance plugin for Claude Code adds a further filter, `children_Amount_Between`.